While reviewing a teammate's infrastructure change, Dmitri, a consultant working for a retail client, notices that a block granting someone access to a Workspace reports an identifier nobody typed in. He assumes it is a separate number for the membership itself. In the Anthropic Terraform provider (`anthropics/anthropic`, public beta), the `anthropic_workspace_member` resource has a single read-only attribute, `id`, of type String, and it is the ID of the User.

That is the same description given to the required `user_id` argument. Being read-only, `id` is not something Dmitri sets in the configuration; he supplies `user_id`, `workspace_id` and `workspace_role`. Wherever `id` is read from this resource, it tells him which User the membership concerns, and the Workspace is identified by `workspace_id`.